Thinking block preservation determines what Claude prompt caching does when non-tool results are passed to a request with thinking. Claude Opus 4.5 and later Opus models, Claude Sonnet 4.6 and later Sonnet models, Claude Haiku 5.5, and all Claude Fable and Claude Mythos models preserve thinking blocks by default, so the cache stays valid. Other models strip all previously cached thinking blocks from context and remove the messages after them from the cache. The tools and system caches remain valid in either group.